A site reliability engineer runs a nightly job that modifies API keys, and one night a change is refused with HTTP status 403. He isn't sure whether running the job again could cause harm, or whom to ask if it keeps failing.

The Claude API's Organization error here is `api_key_requester_unconfirmed`. It means the API could not confirm that the request came from his organization, so it refused a change to an API key. Its details object is `APIKeyRequesterUnconfirmedErrorDetails`, carrying `error_code: "api_key_requester_unconfirmed"`.

It is safe to send the same request again, so his first step is a plain retry. If the error continues, he should contact Anthropic support and give them the `request_id` from the error response. His job should therefore keep that value from the failed response.